Two automated cloud runs can get different results from Anthropic's Compliance API. The one from Claude Code is usually absent, since each run of its cloud scheduled tasks counts as a Claude Code cloud session. A run belonging to a project in the new projects experience (beta coverage) can be returned, and the `project_ids[]` filter relates to that case. The one from Cowork is present as a remote session owned by the task's owner. The field linking that session to the task that started it is `scheduled_task_id`.